Consider a `bearer` credential in a Claude Tag Bundle that is limited to certain HTTP methods. The Claude Tag API (beta, Claude Enterprise organizations only) has no setting for methods: a credential that it adds applies to any method, over HTTPS on port 443. A credential that carries a setting the API lacks, whether a method limit, another port, or extra JSON Web Token (JWT) claims, is therefore reported with `read_only` as `true`. API reads succeed, updates and deletes fail with `credential_read_only`, and people edit it in claude.ai.